A sales operations specialist opens the revenue dashboard each morning and notices it has become sluggish. He wonders whether a chat assistant could help with that or only fetch numbers.

Anthropic's data team described a similar case in its August 13, 2026 article on Claude Tag, its data agent in Slack. A team member asked Claude why a revenue dashboard took a few minutes longer than usual to load. Claude found two problems: query results weren't being cached, and a bug slowed how results reached the page. It notified the dashboard owner, who chose to fix the cache immediately and handle the bug separately.

The owner then asked which other dashboards had slowed, and dozens shared the caching error. Claude wrote the caching fix, the data team member reviewed it, and all impacted dashboards were at full capacity in less than an hour.